**Q: Anthropic just turned on the Continue with Claude dialog box for my connector. How do I check it works for real users?**

Run a test from your listing. Sign-up from your connector, part of the Sign in with Claude beta, offers **Continue with Claude** to people who add your connector. Pick a Claude account on a Free, Pro, Max, or Ultra plan. It must not have your connector yet, and it must have no account in your product. Use a browser that isn't logged in to your product.

Add the connector from your listing, click **Continue with Claude** in Claude's dialog box, and complete the connection. The pages should match those you saw earlier on your connector's test page on claude.ai.